Priyanka, a microbiologist, keeps getting textbook-level replies when she asks an AI about her cultures, and each new session starts from zero. She is also unsure which of her files she wants to upload.

The first three sections of the Claude Academy course AI Fluency for Scientists (beta) take these problems in order. "Lay the groundwork" comes before any work is handed over: she plans how to collaborate with the AI and sets rules for what data she will share. "Give AI the context and goals it needs" explains that AIs tend to answer generically without context, shows how to make that context persist between sessions, and supplies five experiments to try. "Build good habits for working with AI" adds seven habits that apply to any AI tool while leaving the decisions with her.